**Q: Something about the growth line in my model feels too rosy, but I can't prove it. Can Claude sanity-check it?**

Ask Claude to research how similar companies actually grew at the same stage, drawing on your portfolio companies or on public comparables. Claude then tells you whether the forecast is reasonable or too optimistic. Claude Academy gives this follow-up prompt for a company with $50M in annual recurring revenue (ARR):

```
These growth numbers feel optimistic. Pull actual growth trajectories from similar healthcare SaaS companies—either from our portfolio or public comps. Show me year-over-year growth rates for companies that started at $50M ARR. Does our path match reality or are we being too aggressive?
```